"Move everything" keeps a standalone Claude Design project with its owner when it moves to Claude, provided the owner is still a member of the organization and their role includes Artifacts. Someone who was removed by mistake should be added back with the same email before the move. If the owner of a project or design system has left the organization, ownership normally passes to the organization's Primary Owner.